**How much a lost cache costs on a single request**

Paying $1.26, $0.50, or $0.25 USD for one prompt, on Claude Fable 5.1, Claude Opus 5.5, and Claude Sonnet 5.5 respectively, was the result of a system prompt edit. Paying $1.02, $0.41, or $0.20 came from a top-level effort change. The cheap outcomes were $0.026, $0.020, and $0.010 for a mid-conversation system message and $0.025, $0.020, and $0.010 for a per-message effort change. Anthropic measured these in October 2026 at list prices, counting only the prompt side of a Messages API request on a cached conversation of about 101,000 tokens.